**Is catching `ValueError` my whole defense against bad tool arguments?**

*My understanding is that the Claude API's Python SDK throws whenever streamed tool JSON is broken, so one `except ValueError` should cover everything. Correct?*

No, that handler covers only one failure. With eager input streaming (`eager_input_streaming`, which streams tool input as Claude generates it), the SDK raises `ValueError` solely for JSON that it cannot parse at all. Two other failures pass through quietly: a truncated input comes back as a partial object, and malformed JSON can come back as a silently shortened one.

A stream that finishes without an exception therefore doesn't prove the arguments are complete. Keep the handler, then also check whether `stop_reason == "max_tokens"` and validate the parsed input before the tool runs.